# Decision guide: choosing a value for `snapshot` in the Claude Agent SDK

Recording means that Claude Code stores a session's system prompt at the first request and reuses it until compaction. The `snapshot` field controls it. You set the field on the object form of the system prompt, preset or custom, in `systemPrompt` (TypeScript, `@anthropic-ai/claude-agent-sdk` v0.3.257 or later) or `system_prompt` (Python, `claude-agent-sdk` v0.2.153 or later).

**Are you iterating on wording and resuming sessions to test it?** Set `snapshot` to false. Claude Code then rebuilds the prompt for every request, and each edit reaches the resumed session.

```python
from claude_agent_sdk import ClaudeAgentOptions

options = ClaudeAgentOptions(
    system_prompt={
        "type": "preset",
        "preset": "claude_code",
        "append": "Label issues by component and severity.",
        "snapshot": False,
    },
)
```

**Are you in production?** Keep recording on. Without it, resuming with a different `append` or custom prompt means that the next request can't reuse the session's prompt cache and, if the API enforces preserved thinking, that Claude loses the thinking from earlier turns.

**Do you start Claude Code in bare mode?** Passing `--bare` through `extraArgs` or setting `CLAUDE_CODE_SIMPLE=1` leaves recording off outside cloud sessions. To record there, set `snapshot: true` explicitly.

**Is your Claude Code older than v2.1.268?** On those versions, sessions that don't fetch feature flags rebuilt the prompt on every request, and `snapshot` had no effect. That group includes sessions on Amazon Bedrock, Google Cloud's Agent Platform, and Microsoft Foundry.

**None of these?** Recording of an `append` or custom prompt is the default from Claude Code v2.1.265, so the field can stay unset.